# A letter to a new teammate about Claude fast mode

Welcome aboard. You asked when our services turn on fast mode and what it does to the bill.

We use fast mode where someone is watching Claude's answer arrive. It delivers up to 2.5x higher output tokens per second, and we pay a premium rate for that. Our weekly report jobs go the opposite way, through the Batch API, which is asynchronous and 50 percent cheaper. Please don't plan on getting both benefits for one workload, because the Batch API does not offer fast mode.

Five models have listed fast mode prices. Claude Opus 5.6 and Claude Opus 5.5 are the least expensive, charging $8 for a million input tokens and $40 for a million output tokens. Claude Opus 5 charges $10 and $50, and its fast mode is in research preview. The top of the list is Claude Fable 5.2 and Claude Mythos 5.2, at $16 and $80. A 2,000-token reply thus costs $0.08 in output on Opus 5.6, $0.10 on Opus 5 and $0.16 on Fable 5.2.

Long prompts don't move these rates. They apply over the whole context window, and a request above 200k input tokens is billed per token like a short one.

One trap involves Google Cloud, where two offerings have similar names. Anthropic's fast mode figures for Claude Opus 5.6 hold on Claude Models on Google Cloud (Anthropic managed). If a project uses Claude Models on Google Cloud (Google managed), Google Cloud decides the fast mode prices, including the one for Opus 5.6, so take the numbers from Google Cloud's pricing.